**I'm editing a claude-for-legal cookbook and figured the top-level agent should hold the MCP connectors, since it coordinates everything. Is that how it's done?**

No. In the managed-agent cookbooks of Anthropic's `claude-for-legal` repository, the orchestrator (the agent defined in `agent.yaml`) gets local-only tools: `read`, `grep`, `glob` and `agent_toolset`. MCP tools and write tools belong to specific subagent leaves, which are defined in `subagents/*.yaml`. Grant your connector to the subagent that needs it and keep it off the orchestrator.

The repository's CLAUDE.md lists this as one of two cookbook rules that `scripts/lint-tool-scope.py` enforces, and it asks contributors to run the lint before opening a PR:

```bash
python3 scripts/lint-tool-scope.py
```